A pharmacy-supply wholesaler answers order questions with a bot on the Claude API, and its developer has set a calendar reminder to quit comparing cheaper setups after ten working days. The deadline is unnecessary, because the model×effort walk in an eval-driven cost-reduction search ends by its own logic.

In that walk, each cell is one pairing of a Claude model with an effort level, and the incumbent is the configuration currently winning on the developer's eval. Two conditions close the walk together: no unprobed cell projects a cost below the incumbent's, and the extension trigger (the signal for extending the walk) is quiet. When both hold, the incumbent's model and effort setting is the answer, whether that happens on day three or day twelve. If an untested cell still projects cheaper, the stopping condition has not been met. The procedure assumes the app has an eval that measures quality.